**Q: Which follow-ups can close-month hand off to?**

Anthropic's Small Business plugin lists three follow-ups for the close-month skill, each paired with a plain-English phrase:

- `/plan-payroll` goes with "can I make payroll" and is offered if the cash forecast flagged a payroll risk.
- `invoice-chase` goes with "Who owes me money?" and runs on the accounts receivable (AR) that the close has just confirmed.
- `/report-pack` goes with "The weekly pack, on schedule" and makes the numbers recur.

Claude is told to lead with whichever step is most relevant, to make three offers at most, and not to repeat one that the owner declined during that session.